# Preflight checklist: gather your networks before enabling the IP allowlist

Work through this list before restricting a Claude Platform or Claude Enterprise organization with the IP allowlist (beta). A network left off the list is denied once the allowlist applies.

**Name every origin of traffic**
- Data centers
- CI systems
- Offices
- VPNs
- Proxies
- Workers of any self-hosted sandboxes

**Collect the right addresses**
- Write down both the public IPv4 and the public IPv6 addresses of each origin.
- Use the addresses where traffic exits your network. Private ranges like `10.0.0.0/8` don't belong on the list.
- Mark home and mobile addresses, which can often change without notice.
- Mark any shared proxy. Listing its address means an attacker with a leaked key or a stolen sign-in could potentially use that credential by way of the proxy.

**Put each one in an accepted format**
- An entry is one address (`203.0.113.5`) or a CIDR range, meaning an address block with a prefix length (`203.0.113.0/24`, `2001:db8::/32`).
- The widest IPv4 range allowed is `/8`, and the widest IPv6 range is `/32`.
- Count the result: the ceiling is 1,000 entries.

**Find the switch**
- Claude Platform: the **IP allowlist** toggle is on the Security page of the Claude Console, at platform.claude.com/settings/security.
- Claude Enterprise: the same toggle is in claude.ai, on the **Organization and access** page under **Organization settings**.
- The toggle by itself changes nothing. The setting takes hold only after you save.